**1568 or 2576: which limits belong in my coordinate conversion?**

*I've seen both numbers in Python code that maps Claude's coordinates back to an uploaded image. I figured they were interchangeable tuning values.*

They aren't interchangeable. Each Claude model belongs to a resolution tier, which sets the maximum edge length and visual token count an image is resized to fit. When you compute the size Claude processed, use the pair for the model you called:

| Tier | `max_edge` | `max_tokens` |
|---|---|---|
| Standard (the reference resize helper's defaults) | 1568 | 1568 |
| High-resolution | 2576 | 4784 |

A mismatch raises no error. It produces the wrong resized dimensions and silently shifts every coordinate. A 1920×1080 image becomes 1456×819 on the standard tier but fits the high-resolution tier unchanged. If a high-resolution-tier model returns x = 960, dividing by 1456 gives about 0.66 instead of the correct 0.5.